**Checking load calculations for a bridge inspector**

A civil-engineering software vendor is adding an assistant that reviews structural calculations and explains discrepancies. A subtle arithmetic or reasoning slip would mislead an engineer, so the product manager says correctness comes ahead of the monthly bill.

When intelligence matters most, the capability-first approach applies: begin with Claude Opus 5.6 (`claude-opus-5-6`) and optimize for efficiency afterward. It is best for applications where accuracy outweighs cost, complex reasoning, scientific or mathematical applications, tasks that require nuanced understanding, and advanced coding or high-autonomy agentic work. The calculation reviewer falls under the first three.

The team implements on Opus 5.6, optimizes its prompts, and evaluates against known calculations. As the workflow is refined, they can try a more efficient model or a lower level of effort, the parameter that trades intelligence for speed and cost.